The admin screen of a wedding-photography studio's booking tool shows an unreadable blob. Its developer asked the Claude API which file-making abilities exist and printed the whole response object straight onto the page. She wants one tidy line per ability: a short code and a readable label.

Those abilities are Agent Skills, and the call that lists them belongs to the Skills API. In the Claude Python SDK, the list result keeps the Skills in its `.data` attribute. Every item there has an `id`, the short identifier, and a `display_name`, the name to show as a label. With `client` as her configured SDK client:

```python
skills = client.skills.list(source="anthropic")

for skill in skills.data:
    print(f"{skill.id}: {skill.display_name}")
```

Because of `source="anthropic"`, the loop covers Anthropic-managed Skills, so it prints lines for `pptx`, `xlsx`, `docx`, and `pdf`.